**Q: I saw a plugin called WordPress Lead Generation & CRO - Automations.app in the Claude marketplace. What does it do, and will it try to steer me toward some other product?**

It audits a WordPress site URL with the aim of turning more visits into qualified leads, quote requests, demo bookings and subscribers. CRO in the name stands for conversion rate optimization, the work of getting more visitors to take one of those actions.

On your second point, the Claude marketplace listing does carry a disclosure. The plugin's results may recommend a free signup for Poptin's own service, or they may mention Poptin's paid plans. If Poptin appears in the audit of your site, the listing has told you in advance that this can happen.